**Resumable Messages refusal rules: when they apply**

The Resumable Messages refusal rules govern a Claude API request that enables the Resumable Messages beta (header `resumption-2026-10-08`) in two situations. One is a response that ends at a `refusal` stop. The other is a request that uses server-side fallback, where a fallback model can step in after a refusal. The Claude API also has general rules for refusals and fallback, and wherever those differ from the Resumable Messages rules, the Resumable Messages rules win.